Before adding anything to the tools at his architecture firm, office manager Tomás likes to know who built it and whether anyone has confirmed that the builder is who they claim to be. A colleague has suggested a plugin for payment and accounting reports.

The Claude marketplace page for Windsor.ai for Finance answers both questions. It says the plugin is made by Windsor.ai, and it shows the developer tier as Verified. The page defines that tier this way: "Verified plugins come from developers whose identity Anthropic has verified." The definition concerns the developer's identity, which is the point Tomás wanted settled.

The same page files Windsor.ai for Finance under three categories: Finance, APIs and Finances. Finance and Finances appear as two separate entries in that list.